**Where do I actually start the link between an AWS account and the organization holding my Claude user profiles for Amazon Bedrock?**

There are two starting points, and the right one depends on what you want for that account.

Start from AWS, always, if the account should have Enterprise Frontier Safeguards or zero data retention (ZDR). Your Anthropic account team can explain how to do that, so ask them.

For any other account, make the link from the Verification Portal. Afterward, tell your account team which accounts you linked.

The link is needed for each AWS account that sends user profile IDs to Amazon Bedrock, and the choice is made account by account. Work out which case applies beforehand, because you can't unlink an account yourself.